**`occurrence_id` and `schedule_for_reminder` on Zoom's DELETE meeting request**

`occurrence_id` and `schedule_for_reminder` are two optional query parameters that the `deleteMeeting` example in the partner-built Zoom plugin (anthropics/knowledge-work-plugins) can add to a Zoom DELETE meeting request. The first cancels a single occurrence of a recurring meeting. The second sends a cancellation email. The function fills them from its `options` argument, reading `options.occurrenceId` and `options.scheduleForReminder`.

```javascript
if (options.occurrenceId) {
  params.append('occurrence_id', options.occurrenceId);
}

if (options.scheduleForReminder !== undefined) {
  params.append('schedule_for_reminder', options.scheduleForReminder);
}
```